**Async tools widen the opening for impostor results**

Async tools on the Claude Messages API answer a slow call with `status: "running"` and deliver the outcome afterward, sometimes much further along in the conversation. That distance raises the chance that prompt injection can make fake text look like the tool's result. During the wait, text in a different tool's output can resemble the pending result, and Claude sometimes treats it as real. The API can't prevent this, so the application needs to plan for it.